**Webhook deliveries timing out on long sessions**

*My handler for `session.status_run_started` does `await drain()` and then returns. I figured that was the safe order, so Anthropic only gets a response once the work is done. Deliveries keep timing out, though. This is a Claude Managed Agents self-hosted sandbox in Python.*

The `await` is the bug. Draining the work queue means servicing whole session runs, and a session run outlives the webhook delivery timeout, so the drain must never be awaited inside the HTTP handler. Acknowledge the delivery and start the drain as a background task:

```python
asyncio.create_task(drain())
return {"status": "accepted"}
```

Here `drain()` is your coroutine that polls the queue and passes each item to `handle_item()`. Because the work continues after the response is sent, keep the process alive until the drain finishes.